`/setup-zoom-oauth`, a skill in the partner-built Zoom plugin, gives Claude a five-step workflow for Zoom authentication:

1. Determine the app model and who is authorizing whom.
2. Choose the correct grant flow.
3. Identify minimum scopes for the user flow.
4. Define token storage and refresh behavior.
5. Route into the deepest relevant reference docs only after the above is clear.

The last step is conditional, so Claude turns to detailed documentation once the first four are settled.